Prefill refers to ending the Messages API `messages` list with an assistant turn that the model then continues. Claude Haiku 4.5 allows it as long as thinking is off. Claude Haiku 5.5 returns a 400 error for it, and turning thinking off does not change that. The last entry in `messages` has to be a user turn:

```json
"messages": [{ "role": "user", "content": "..." }]
```